**Could someone show me what a proper "not found" response for an MCP resource actually looks like on the wire?**

Here is an example that follows the Model Context Protocol (MCP) specification version 2026-07-28:

```json
{
  "jsonrpc": "2.0",
  "id": 5,
  "error": {
    "code": -32602,
    "message": "Resource not found",
    "data": {
      "uri": "file:///nonexistent.txt"
    }
  }
}
```

It is a JSON-RPC error response, with an `error` object rather than a `result`. The code `-32602` (Invalid Params) is the one servers MUST use when a requested resource does not exist. The message reads "Resource not found", and the URI of the missing resource, `file:///nonexistent.txt`, appears in `error.data.uri`.